A developer who used Claude Code in both `vscode` and `tmux` on one day shows up in more than one record, and reading just one would understate that person's totals. Records are split by every combination of `terminal_type`, `customer_type`, `subscription_type` and `is_remote`, so they need summing per user or API key. The Claude Code Analytics API calls that user or key an actor.